A `POST` from Claude Tag that used to succeed through the network access setting of an Anthropic-hosted environment can begin failing right after someone allows the host in a Bundle. The new rule, created without a `methods` list, covers just `GET`, `HEAD` and `OPTIONS`. The `POST` then matches nothing on a host that is now limited by method, so it is refused unless a credential or a second allow rule matches. The cause is the default method list of an allow entry in the beta Claude Tag API, offered only to Claude Enterprise organizations.